**We batch our Safety Case reviews for the end of the week. Is it fine to fetch the flagged messages then too?**

Fetch them earlier. In the Safety Cases API (beta, part of the Compliance API), flagged messages expire, so each one should be read and saved as soon as its Safety Case arrives. Your reviewers can then work from the saved copy.

Every read reports the expiry time in `content_expires_at`. That time falls at most 28 days after the `created_at` of the message itself, so the clock starts with the message and not with the Safety Case. A Safety Case that is still open adds no time. Treat `content_expires_at` as an upper bound as well, because a message can stop being readable before that time arrives.